**Q: I'd like Claude to lean on my MCP tools more than it does. Is there a setting for that in the server definition?**

Look to the system prompt. For servers attached with the MCP connector (beta) in the Claude Messages API, the system prompt is how you steer how readily a supported model, such as `claude-opus-5-6`, calls Model Context Protocol (MCP) tools. The `mcp_servers` definition is for connection details: `type`, `url`, `name` and an optional `authorization_token`. As a baseline, Claude calls a tool when the request maps to that tool's described capability, and it answers general knowledge questions about the service directly. Write your system prompt guidance with that starting behavior in mind.